Seven, four, and four are the model counts on the platforms that fall short of the full nine for preserved thinking, the Claude feature that determines which earlier reasoning a model can still use. The seven belong to Claude Platform on AWS. The two fours belong to Microsoft Foundry (hosted on Azure) and to Amazon Bedrock, which is separate from Amazon Bedrock (bedrock-runtime). None of the three lists Claude Mythos 5.2 or Claude Mythos 5.1.